**When a mod's positioned box looks different in VS Code**

Setting a position on a box has no effect when a Claude Code mod's output is drawn in the VS Code extension. That extension disregards certain element props and renders the element as though they were never written. For the `Box` element, the disregarded set is `position` and its companions `top`, `left`, `right`, and `bottom`, plus `alignSelf`, `borderDimColor`, and `hover`. A mod, meaning a plugin whose `ui.render` hook returns element trees, shouldn't rely on those props for VS Code users.